**Q: My MCP client fires a suggestion request on every keystroke and breaks when the reply is incomplete. What is the recommended behavior?**

Both habits go against the recommendations. For completion, the feature that suggests prompt and resource template argument values through `completion/complete`, the Model Context Protocol (MCP) 2026-07-28 specification gives clients three SHOULD items. Debounce rapid completion requests, which means waiting for a burst of typing to settle before sending. Cache completion results where appropriate. Handle missing or partial results gracefully. On that last point, remember that `total` and `hasMore` are optional fields in the result, so a valid reply may leave them out.